**How a self-hosted agent reaches its memories with file tools**

An agent in a self-hosted Claude Managed Agents session works on memories the way it works on other files, through `read`, `write`, `edit`, `glob` and `grep`. This is possible because the memory stores attached to the session exist as local directories that the file tools are permitted to use. The Python, TypeScript or Go SDK worker, `EnvironmentWorker`, grants that permission by putting the directories in the tools' `allowed_roots`. For a store whose attachment specifies `access: "read_only"`, it also lists the directory in `read_only_roots`.